**Q: I don't have a lawyer at all. Where does the product-legal plugin suggest I start looking?**

For users who choose "non-lawyer without regular attorney access," the cold-start-interview skill of the product-legal plugin (Anthropic's anthropics/claude-for-legal repository) names your professional regulator's referral service as the fastest starting point. It lists the bodies by place:

- **US:** the state bar
- **England & Wales:** the SRA or the Bar Standards Board
- **Scotland, Northern Ireland, Ireland, Canada, Australia:** the Law Society
- **Elsewhere:** your jurisdiction's equivalent

On cost, the skill says many offer free or low-cost initial consultations. It says "many," not all.